The lone maintainer of a nonprofit's website is happy to have Claude add some movement to the pages. She dreads inheriting long scripts that she will have to read and look after, and she wants to set limits in her prompt.

Suitable limits are written into `FRONTEND_AESTHETICS_GUIDE.md`, the prompt guide in Anthropic's archived repository `anthropics/riv2025-long-horizon-coding-agent-demo`. Its `<use_animations>` block ends like this:

```
Focus on high-impact animations that enhance the visual experience. Favor CSS-only solutions where possible, and when JavaScript is needed, keep it concise and modern.
```

Three instructions to Claude are packed in here. Effort goes to high-impact animations. CSS alone is the preferred means wherever it can do the job. JavaScript is not banned, but when it is needed it should be concise and modern. The maintainer can paste these two sentences into her prompt as they stand.